**"Test your skills": checking a custom Claude skill**

"Test your skills" is one of Anthropic's best practices for skills in Claude. After uploading a custom skill, which is a user-made package that teaches Claude a specific workflow, the user should test it with a few different prompts. The aim is to make sure that the skill works as expected. Uploaded custom skills are listed in Customize > Skills, where each one can be toggled on or off.